# Questions and Answers: Running Claude on Several Cloud Platforms

**Can one model ID serve every platform?**
Nearly. The Claude API IDs `claude-fable-5-2`, `claude-opus-5-6`, `claude-sonnet-5-6` and `claude-haiku-5-5` also identify these models on Microsoft Foundry, Claude Platform on AWS, Claude Models on Google Cloud (Google managed) and Claude Models on Google Cloud (Anthropic managed). Amazon Bedrock is the exception.

**What does Amazon Bedrock call them?**
Claude Fable 5.2 is `global.anthropic.claude-fable-5-2`, Claude Opus 5.6 is `global.anthropic.claude-opus-5-6`, Claude Sonnet 5.6 is `global.anthropic.claude-sonnet-5-6`, and Claude Haiku 5.5 is `anthropic.claude-haiku-5-5`. A Bedrock ID given this way is the one on the bedrock-mantle endpoint. Where Bedrock serves a model solely through bedrock-runtime, the value is the inference profile ID.

**What do I send on Microsoft Foundry?**
Send the deployment name. Deployments default to the Claude API model ID, or its alias if the model has one.

**Which endpoint types are available?**
Claude Models on Google Cloud (Google managed) offers global, multi-region and regional endpoints. Bedrock offers two types for Claude Sonnet 4.5 and later: global endpoints with dynamic routing and regional endpoints with guaranteed data routing.

**Do the models retire on the same day everywhere?**
Not necessarily. Anthropic's commitment covers the platforms it operates. There, retirement comes no sooner than December 21, 2027 for Claude Opus 5.6 and Claude Sonnet 5.6, November 9, 2027 for Claude Fable 5.2, and October 7, 2027 for Claude Haiku 5.5. Foundry keeps to the Claude API lifecycle schedule. Bedrock and Claude Models on Google Cloud (Google managed) set lifecycle dates of their own.